**v7 in about a week of internal testing**

About a week into internal testing, the team behind Anthropic's buying agent had reached v7, and after launch it went on releasing prompt changes every week. Carl Johnson of Anthropic, writing on September 30, 2026, noted that the team could easily direct new sessions to an earlier version if the need arose. What allowed this was the platform's practice of storing each change to an agent as a separate version, a feature of Claude Managed Agents.